**`OrganizationRole` values in the Claude API**

`OrganizationRole` is the type of the `role` field on an `OrganizationUser`, the member object returned by the Claude API's List Users endpoint, `GET /v1/organizations/users`. The field gives the user's role in the organization and takes one of nine values: `admin`, `billing`, `claude_code_user`, `developer`, `managed`, `membership_admin`, `owner`, `primary_owner` or `user`. A member record might, for example, contain `"role": "admin"`.